Workload Identity Federation and the Developer API key divide server-side Claude API authentication between them. The dividing line is the identity provider, a service that gives a workload a signed token saying what it is.

| Where the code runs | Method |
| --- | --- |
| CI, or a server or cluster with an identity provider | Workload Identity Federation |
| A server with no identity provider | Developer API key |

GitHub Actions, AWS, Google Cloud and Kubernetes are examples of environments that issue such tokens.